**How to word an auto mode allow rule**

A Claude Tag auto mode allow rule, which pre-approves an action so the permission checker doesn't stop it, is one plain sentence describing work approved in a scope. An example is "Deploying to our staging cluster from a session in this channel is a normal, approved workflow." Allowed actions run with no approval in the moment, so name the tool, the action and the environment, and place rules that unlock sensitive systems on the narrowest scope (channel, workspace or organization) that needs them.